SEP-2577, created 2026-04-14, argued that deprecation followed by removal was a less disruptive path for Roots, Sampling and Logging in the Model Context Protocol (MCP) than relocating them to extensions. The proposal observed that many clients and servers already implemented these features. With deprecation, those implementations could go on using them as-is through the transition period and then simply stop once the features were removed.